**Second run of my Academy sync: what changes in the request?**

*The first full pull worked. Python, Claude Enterprise.*

Add one filter. Keep the largest `updated_at` you've read from the Admin API's Claude Academy enrollments, and send it as `updated_at_gte`:

```python
import anthropic

client = anthropic.Anthropic()
last_updated_at = "2026-10-08T18:04:10.250000Z"

enrollments = client.organization.academy.enrollments.list(
    updated_at_gte=last_updated_at,
    order_by="updated_at",
    order="asc",
    limit=1000,
)
```

You get the enrollments (one member's record in one course) that changed since then, using the same `read:academy` key. Three limits apply. Unchanged enrollments can come back too. Enrollments that left the list aren't reported. And one might not be returned when its member rejoined the organization, or when an email address or course title changed.